Firmware for a smart thermostat should ship only after a bench test on real hardware passes. The developer's safeguard is one line in the system prompt: "Do not push firmware until the test result says pass."

That line isn't enough. The agent, on `claude-opus-5-6`, uses async tools on the Claude Messages API, so the bench test is answered with a `tool_result` whose `status` is `"running"` and the outcome arrives later. Claude keeps working while a call runs, which means it can call the push tool before the test has passed.

With async tools, the application's own code is the main safeguard for risky steps such as a deploy, refund or payment that need an approval or a check first. Claude's reading of a tool result must not be what holds the step back. The function behind the push tool should refuse until the company's own records show the pass.